# Design note: building on Claude Managed Agents through the Claude API

## Goal

Our application will run agents from its own code. The Claude API, the RESTful API at `https://api.anthropic.com`, exposes Claude Managed Agents as well as Claude models, so agent sessions in managed cloud sandboxes are reachable through it.

## The three agent APIs (all beta)

| Concern | API | Endpoints |
| --- | --- | --- |
| Reusable, versioned agent configurations | Agents API | `POST /v1/agents`, `GET /v1/agents` |
| Sandbox templates for agent sessions | Environments API | `POST /v1/environments`, `GET /v1/environments` |
| Stateful agent sessions in managed cloud sandboxes | Sessions API | `POST /v1/sessions`, `GET /v1/sessions/{id}/events/stream` |

We will define each agent's configuration in the Agents API, describe the sandbox template in the Environments API, and run the work through the Sessions API. The design has to treat all three as beta features.

## Related APIs outside the beta group

Custom agent skills have their own home. The Skills API creates and manages them through `POST /v1/skills` and `GET /v1/skills`. Files that several API calls need are uploaded and managed with the Files API, at `POST /v1/files` and `GET /v1/files`.

## Authentication

Developers working on their own computers sign in with the CLI by running `ant auth login`. Our CI jobs use Workload Identity Federation, the method for CI and for servers with an identity provider.